**Q: We got an MCP tunnel running for our Claude Platform workspace. I assume people chatting on claude.ai can now use the same internal servers through it?**

That assumption doesn't hold. A tunnel on Claude Platform (research preview on the Claude API) ties a workspace to your private Model Context Protocol (MCP) servers, for use from Claude Managed Agents or the Messages API. Reaching those servers from claude.ai takes a second, separate setup: an MCP tunnel in Claude Enterprise. The Claude Enterprise tunnel comes with network requirements and a security model of its own, so review those independently and don't assume the firewall rules or security review from your Claude Platform tunnel carry over.